**Predict the outcome: four updates to an agent that has an advisor**

Each case updates an agent in Claude Managed Agents (beta) whose `multiagent` block includes an advisor, the model that the primary thread consults for guidance. An agent's block has either the `multiagent_20261001` type or the older `coordinator` type.

**Case 1.** The agent is `multiagent_20261001`, and the update leaves `advisor` out.
*Outcome:* The advisor stays. Omission does not remove it.

**Case 2.** The same agent receives this value for `multiagent`:

```json
{"type": "multiagent_20261001", "advisor": {"type": "disabled"}}
```

*Outcome:* The advisor is removed. For this type, the explicit `disabled` member is the way to do it.

**Case 3.** A `coordinator` agent whose `agents` list holds two workers and the advisor receives the block from case 2.
*Outcome:* More changes than intended. The update switches the type, and a change of type replaces the whole block. The `agents` list is dropped, workers included, and `subagents` and `workflows` take their defaults, which are on. The correct update resends the `multiagent` block, still of type `coordinator`, with both workers in `agents` and the advisor entry left out.

**Case 4.** A `coordinator` agent whose only `agents` entry is the advisor receives:

```json
{"multiagent": null}
```

*Outcome:* The advisor is removed. This form is meant for an agent whose advisor was its only entry.

Leaving the advisor out therefore has opposite effects on the two types: it keeps the advisor in a `multiagent_20261001` update and removes it from a resent `coordinator` list.